`authorization_token` holds a credential that the developer obtains and maintains. For a Model Context Protocol (MCP) server that requires OAuth authentication, finish the OAuth flow before calling the Claude Messages API, then place the resulting access token in that server's definition for the MCP connector (beta). Refreshing the token as needed is also the developer's job.

```json
{
  "type": "url",
  "url": "https://example-server.modelcontextprotocol.io/sse",
  "name": "authenticated-server",
  "authorization_token": "YOUR_ACCESS_TOKEN_HERE"
}
```